**If we build on Claude for commerce and something breaks in production, do we open a support ticket for it?**

Don't plan on that. Claude for commerce is an open-source blueprint: a reference implementation that you fork and adapt, not a supported product or a hosted service. What you get is working code for both sides of a store. The shopping agent sits inside your app, where customers use it. The merchant agent serves the people who run the store, meaning either your own operations staff or the sellers on your platform. Both agents come implemented three ways: on the Messages API, on the Claude Agent SDK, and on Claude Managed Agents.